An IT lead at a robotics company wants engineers' coding work to stay off their laptops, and her Claude Desktop profile enforced that. The company is now adopting the Enterprise Admin Console, and she wonders whether the rule survives and whether it lapses briefly at startup.

The key is `disableDesktopLocalSessions`, which turns off local Code sessions in Claude Desktop. When a user signs in to a console organization and chooses it, the device moves to the console's configuration, and the value from the profile or its bootstrap server stops applying, even where the console leaves the key unset. The console's value then applies together with the value in Claude Code's managed settings on the device, so she sets the key in the console.

At a launch, until the app downloads the console's configuration, local Code sessions stay off if the last download turned them off.